Students of a music-theory tutor work through long harmony exercises, and the app has the Claude API compact older turns. The developer wants a repeatable experiment showing that Claude's reasoning on the newest exercise still counts afterward.

The test has four steps, all on one model that runs the preserved-thinking prefix check, such as Claude Fable 5.1:

1. Hold a short conversation with thinking on.
2. Compact the older turns, leaving out at least one turn that contains a thinking block.
3. Send the compaction block, that kept turn and a new `user` message, in this order, with `thinking.block_binding.prefix_mismatch_behavior` set to `"error"`.
4. Read the result: 200 with an empty `input_transformations` array passes, and a 400 about a block bound to a different conversation fails.

The feature is in beta and uses two headers, `compact-2026-09-04` and `thinking-binding-controls-2026-08-01`.